**Q: You told me to report a download on whichever call is running when it completes. That call returned `is_error: true`. Do I attach the event anyway?**

No, hold it back. For Claude's browser use tool (`browser_toolset_20260801`), `state_changes`, the list where download events are reported, must never be sent on a result with `is_error: true`. The `browser_state` block that contains the list is excluded from error results altogether, so the failed call returns error text only.

Keep the pending event in your executor and report it on the next successful result, under the same `download_id`. This applies to any download event that occurs during a failed call, whether it's `download_started`, `download_completed` or `download_failed`. If several calls fail in a row, the event waits until one succeeds.